**My Claude Agent SDK script runs from a subfolder of my repo, and it ignores the `.claude/settings.json` at the repo root. I thought it would search upward. Why doesn't it?**

Project `settings.json` has no parent-directory fallback. The Claude Agent SDK loads it from `<cwd>/.claude/` only, where `<cwd>` is the working directory. That directory comes from the `cwd` option, and when the option is unset it is the current directory of your process. Since `cwd` determines where the SDK looks for project-level inputs, starting in a subfolder means it checks that subfolder's `.claude/` for `settings.json`. Set `cwd` to the repository root so that the file is found, and make sure the setting sources include `"project"`.